A support-software vendor runs separate MCP servers for tickets and for reporting, and some customers have bought only tickets. Its token endpoint currently echoes back whatever server and permissions a request names, and it crashes when no permissions are listed.

The requests carry workload authorization grants, short-lived JWTs identifying agents in Claude Managed Agents (beta, available by request). Two of the required checks cover these gaps:

- **Resource:** the `resource` parameter, such as `https://mcp.example.com/mcp`, must identify an MCP server this customer may use. A tickets-only customer asking for the reporting server is refused.
- **Scope:** the caller must be allowed the scopes in the `scope` parameter, for example `tickets:read`. The parameter can be missing, and in that case the vendor checks the caller against its default scope.